A furniture designer learns that a rival holds a patent on how its chair looks, with a number starting with `D`. His company's counsel is already using the `fto-triage` skill from the ip-legal plugin in Anthropic's claude-for-legal repository, and he assumes it will cover this patent too. It will not, because the skill does not analyze design patents.

According to the skill, design patents use an entirely different test from utility patents: the ordinary observer test under *Egyptian Goddess, Inc. v. Swisa, Inc.*, 543 F.3d 665 (Fed. Cir. 2008) (en banc). That test looks at overall ornamental appearance, and there is no claim chart. The skill tells Claude to flag the design-patent overlap as a separate workstream and to route it to the `infringement-triage` design patent branch and to design patent counsel.